# Memo to a new teammate: before you switch on Resumable Messages

Welcome aboard. Resumable Messages lets a Claude turn that stopped be continued with a resumption token, and four questions decide whether it suits your workload.

**Is beta acceptable?** You opt in with the beta header `resumption-2026-10-08`. The feature falls under our agreement with Anthropic, such as the Commercial Terms of Service, and under the Beta Services section of the Service Specific Terms. If another feature tells you how to handle a particular stop, follow the Resumable Messages rules instead for any request that enables it.

**Is your model covered?** The supported IDs are:

| Family | Model IDs |
|---|---|
| Fable | `claude-fable-5-2`, `claude-fable-5-1`, `claude-fable-5` |
| Mythos | `claude-mythos-5-2`, `claude-mythos-5-1`, `claude-mythos-5` |
| Opus | `claude-opus-5-6`, `claude-opus-5-5`, `claude-opus-5`, `claude-opus-4-8` |
| Sonnet | `claude-sonnet-5-6`, `claude-sonnet-5-5`, `claude-sonnet-5` |
| Haiku | `claude-haiku-5-5` |

**Is your platform covered?** It is in beta on the Claude API, Claude Platform on AWS, Microsoft Foundry, both the Anthropic managed and Google managed versions of Claude Models on Google Cloud, Amazon Bedrock, and Amazon Bedrock `bedrock-runtime`. The two Bedrock offerings exclude AWS GovCloud. On a cloud platform you still send the beta header, and the token uses up part of that platform's request size limit.

**Does your request shape restrict pausing?** With a strict tool or an output format, the only place a request can pause is directly after a server tool call or result. The same holds for requests to a model that can't continue an incomplete block, and for some requests with `stop_sequences`.